Two founders of a tutoring startup disagree about tooling. One wants every Claude API call in application code. The other wants shell commands, and worries that picking one side will lock them out of features.

Neither choice costs them features, because the Anthropic CLI (`ant`) and the SDK hit the same API. The guideline is "CLI for the control plane, SDK for the data plane", and it concerns where a call lives.

The control plane is the fairly static setup, such as agents and environments, which the team defines, configures and debugs. That work sits in the repo, CI and the terminal, and `ant` suits it. The data plane is the live traffic of sessions and events, created on every task or turn. For the tutoring product, the tutor agent is defined with `ant`, while each student's session is driven from application code through the SDK.